Hannah leads a small data team and is tired of review comments that name a concurrency bug but leave the choice of repair open. She wants to know whether an AI reviewer can lay out the alternatives and pick one.

The Claude Cookbook tutorial on the memory tool (May 22, 2025), which lets Claude keep notes across conversations, contains such a review. Running as `claude-sonnet-4-6`, Claude Sonnet 4.6 examines a multi-threaded Python web scraper with a race condition, described as several threads modifying shared lists without synchronization. It offers three fixes. The first is a thread lock, `threading.Lock()`, labeled the traditional approach. The second is thread-safe collections, using `Queue`. The third collects results from futures in the main thread, so that shared state is avoided.

Claude recommends the third, calling it the best and cleanest approach, and writes the complete corrected `WebScraper` class with it.